**Showing current dashboard numbers to colleagues without connector access**

A colleague who lacks access to the data connectors behind a dashboard can still open the shared dashboard and find current numbers in it. What that viewer gets is restricted to results from queries approved by the person sharing, with no ability to run different queries using that person's access. This feature of Claude Data is called live sharing, and Anthropic released it in beta on November 10, 2026.